**Q: What do I need to fill in before pasting the Claude Code Migration Kit's stress-test prompt?**

`prompts/03-stress-test.md` has five placeholders:

- `[3]`: the number of files to test.
- `[target language]`: the language being migrated to.
- `[target formatter]`: the formatter run over both trial translations before they are compared.
- `[implementer model]`: the model for translators and the pilot implementer.
- `[reviewer model]`: the model for reviewers and the diff inspector.

The two model names are not chosen on the spot. Take `[implementer model]` and `[reviewer model]` from the Model plan that was signed off earlier, at the feasibility gate.